When every session of a Managed Agents deployment should begin with a codebase, an uploaded file or a memory store already in its container, those items are declared once, at deployment creation. The beta Claude API accepts three kinds, identified by `type` as `github_repository`, `file` and `memory_store`, and allows up to 500 entries in total. The list is optional and is passed to `POST /v1/deployments` as the `resources` array.

```json
"resources": [
  {"type": "file", "file_id": "<file_id>"},
  {"type": "memory_store", "memory_store_id": "memstore_example1"}
]
```